Four tools are listed for working with a Shippo shipping account from Claude. Two of them have "execute" in their names, `shippo_read_execute_tool` and `shippo_write_execute_tool`, and the remaining pair are `shippo_list_tools` and `shippo_describe_tool`. Together they make up the tool list of the Shippo connector in the Claude marketplace, an integration for multi-carrier shipping across USPS, UPS, FedEx, DHL, and 40+ more carriers.